**Why a teammate runs on the lead's model instead of the one requested**

A teammate in an experimental Claude Code agent team can land on the lead session's model even though another was selected. The requested value was blocked and no same-family replacement applied: it wasn't a family alias like `opus`, or the provider doesn't support alias substitution, or no version of the family is permitted. Before using the lead's model, Claude Code attempts `CLAUDE_CODE_SUBAGENT_MODEL` if you set it, subject to identical checks. The blocking comes from the `availableModels` allowlist.